**Q: Forgot to tag Claude, so I edited my message and added @Claude. Nothing happened. Bug?**

That is expected behavior. Editing a Slack message doesn't start a new Claude Tag task and doesn't re-address Claude, even when the edit adds `@Claude` to the text. To start a working session, send a new message that contains `@Claude` and states what you need in the same message. If a session is already running in the thread, post a new reply there instead, since Claude responds to replies. Within such a thread an edit arrives only as a note showing the before and after text, which is not the same as asking Claude to do something.